Before agreeing to join a trial, a person should have the opportunity to talk it over with family or surrogates, and may ask questions before signing the consent form approved by the Institutional Review Board. Purposes, procedures, potential risks and research participants' rights are explained by the investigator in understandable terms. Consent, so described, begins ahead of agreement and lasts as long as participation does. This is the customizable sample wording in Section 10.1.1.2 of FDA-Clinical-Protocol-Template.md, from Anthropic's anthropics/healthcare clinical-trial-protocol skill.